**Comparing fairly when the scored artifact is generated**

Some Claude-powered apps are scored indirectly: the lever being tuned feeds a build with random variation, and the eval scores what that build produces. Reusing one built artifact leaves the build's variance unsampled, so rescoring it gives an incomplete picture of the noise. During eval hill-climbing, the run that serves as the comparison for a candidate change therefore has to repeat the build as well as the scoring. This rule applies to the no-change control whenever a stochastic build lies between lever and score.